**We run a lot of outbound. With the Apollo plugin's sequence loading in Claude, I assume deduplication is still on us before contacts get enrolled?**

No, deduplication is part of the skill. One-shot sequence loading, one of the 3 pre-built skills in the Apollo plugin for Claude Code and Cowork, runs four steps from a single request: Apollo finds the contacts, enriches them, deduplicates them and bulk-loads them into your outreach sequence. You also get a full enrollment summary both before and after enrollment. The plugin's listing illustrates the skill with the request "Find and enroll decision-makers at my top 10 target accounts into my Q1 outbound sequence."